A quality assurance manager keeps seeing bugs slip past his team because they come from sequences of actions that nobody thought to try. He is deciding where next year's testing budget should go and looks for what other companies are funding.

One data point comes from Anthropic's customer story on Capitec, a South African bank serving over 26 million clients. The story says Capitec is investing heavily in agentic testing, meaning testing carried out by an AI agent. It gives an early result from that work: Claude has already found faults that no human tester would have tried. The investment is described as ongoing. It sits alongside another use of Claude for quality at the bank, where Claude screens every code commit before a human reviews it and sends at least half back for falling short of Capitec's standards.